Set `anthropic-workspace-id` on Claude API requests when the API key is a personal or service account key scoped to the organization. The header's value is the workspace ID. In the Anthropic Rust SDK (beta), selecting the workspace is available as a per-request option. API keys are not the only way to authenticate: Workload Identity Federation is also among the authentication options.